The owner of a small bakery bought extra usage credits for Claude during a busy season of menu writing and supplier emails, and a good part of that purchased balance is unspent. He now wants to drop his Claude Pro plan and expects the leftover money to come back to his card. It won't. Cancelling a Claude Pro, Max, or Ultra subscription doesn't refund usage credits that were purchased. The balance stays on his account, but usage credits can only be used with an active paid plan. Because his cancellation takes effect at the end of the current billing period, he can still spend the credits until then. After that, he can't use the balance unless he has an active paid plan again.